**After editing a prompt in commerce-agents**

Editing a fence notice, a skill, a tool description or prompt text in the anthropics/commerce-agents repository calls for re-deriving `system.md`, the file kept in a role's Managed Agents manifest directory. Deploy dry runs and web builds are added by running:

```bash
python scripts/verify_all.py
```

The basic check chains ruff, pytest and a comparison step:

```bash
ruff check . && ruff format --check . && pytest && python scripts/check.py
```

The comparison between the edited text and `system.md` is the work of that final script, `scripts/check.py`.